An operations manager at a furniture workshop needs to pay a lumber supplier and shift some funds, and later wants to see which of these requests are on record for sign-off. The workshop uses Mercury, and he works in Claude.

The Mercury plugin for Claude has two money-movement tools, `requestSendMoney` and `requestTransferMoney`. They set up payments and transfers for approval in Mercury, so the step taken from Claude is a request that awaits approval there.

Three further tools deal with those approval requests:

- `listSendMoneyApprovalRequests`
- `listTransferMoneyApprovalRequests`
- `getTransferMoneyApprovalRequest`

The first concerns send-money requests, and the other two concern transfer requests. The Mercury listing cautions that AI-generated responses and suggested actions may vary and are not guaranteed, and it asks users to review outputs before taking action.